**Does Perseus Vault send usage data anywhere?**

According to its listing on the Claude marketplace, it does not. The listing describes Perseus Vault, a persistent memory plugin for Claude, as fully local and makes three specific claims: it never phones home, it has no telemetry, and it is air-gapped by default. These are the listing's statements about the product. They sit alongside its description of the architecture, which is a single Rust binary with an embedded SQLite database and zero cloud dependencies.